**A colleague told me to check Gateway-managed Claude Code, but I can't find it anywhere in our console. Is it on?**

It's off. When the Enterprise Admin Console doesn't show the **Gateway-managed Claude Code** switch, the switch is off.

Even where it does appear, it changes nothing for Claude Code in a terminal if your setup has an identity provider. The case to watch is the switch being on with **Interactive sign-in** and no identity provider. There, a provider that the developer or the computer set stays in use until the developer runs `/login` in Claude Code. After that, the session follows the gateway's own settings, and none of your console settings apply.